Closing the laptop lid drops the connection between a ferry operator's crew-scheduling tool and its Claude agent, and on waking the tool has no idea what was pending. Claude Managed Agents keeps that information in the paused session. Read the most recent `session.status_idle` event: its `stop_reason.event_ids` lists the calls to answer. With async tools, a waiting call might not be listed there.

The shift swaps are custom tool calls, run by the operator's own code. One that was approved before the lid closed still shows `ask` as its `evaluated_permission`, so that value alone is no reason to prompt the scheduler again. Look through the session's events for your own `user.tool_confirmation`, and if it is there, send only the `user.custom_tool_result`. In `events.list()`, a confirmation counts only with a `processed_at`. Skip any call whose thread has terminated or that shows a result you didn't send.